**Q: I assumed `/claude-api latency-optimize` always runs a big fixed audit. I only have one question. Is it overkill?**

It isn't a fixed audit. This latency workflow in the claude-api skill, which shortens the time per completed task in Claude API applications, is meant for several sizes of job. You can get one question answered, have one idea tried, ask for a list of options, request a link to the right documentation page, or start an unattended search for speedups.

You decide which changes get examined, how deep the work goes and when it stops. Six ground rules stay fixed in every mode because they protect the result. They cover proof of a win, same-run comparison, honest handling of noise, approvals, freshly fetched facts, and reporting seconds, quality and cost together.